**My eval for a Claude-powered app is tiny, and a second one scores ranking across cases. Do I still hold out a test set?**

No, don't split in either situation. When you hill-climb (change the app, rerun a fixed eval, repeat) on a small set, or on a cross-case metric such as pairwise ordering or ranking that fragments inside a slice, work with the whole set:

- Score every case each round.
- Lean on reps, meaning repeated runs of each prompt, to tighten the noise.
- Have the analyzer, which reads transcripts to propose changes, read a few targeted failure transcripts rather than a fixed slice.

Because nothing is held out, label the per-round scores as directional in the report.